Product copy at a coffee roaster must come from its two writer agents, which were tuned to the brand's voice. The developer tried a prompt line saying "never invent other helpers" and wants an actual setting.

Claude Managed Agents (beta) has one in the `multiagent_20261001` block: `inline_agents: {"type": "disabled"}`. Under `subagents`, it limits delegation to the listed agents. Under `workflows`, it stops a workflow (the agent-written program that runs many agents in phases) from defining its own. In Python:

```python
multiagent={
    "type": "multiagent_20261001",
    "subagents": {"type": "enabled", "predefined_agents": [...],
                  "inline_agents": {"type": "disabled"}},
    "workflows": {"type": "enabled", "predefined_agents": [...],
                  "inline_agents": {"type": "disabled"}},
}
```

Wherever inline agents are disabled, the matching `predefined_agents` list must hold at least one agent; otherwise the API returns a 400. The two lists are separate, so the writers go in both. This type isn't accepted on Amazon Bedrock.